# Practice problems: skill listing, display and notification settings in Claude Code

**1. A skill clutters your setup, and you would rather leave its SKILL.md file alone. Which key helps?**
`skillOverrides` hides or collapses a skill without any edit to that file.

**2. The skill listing takes more context than you like. Name two keys that address it.**
`skillListingBudgetFraction` changes how much context is reserved for the listing, up or down. `skillListingMaxDescChars` puts a cap on the length of each skill's description in it.

**3. Can a team share those three skill keys in `.claude/settings.json`?**
It can. All three are valid in any settings file, which means that project file, the user file `~/.claude/settings.json`, the local file `.claude/settings.local.json` or managed settings from the organization.

**4. A colleague wants a quieter terminal, with no tips in the spinner and no "Cooked for" line after responses.**
`spinnerTipsEnabled` can hide the tips shown while Claude works, and `showTurnDuration` can hide the duration.

**5. Another colleague wants to see more: Claude's thinking, and a way to clear context when accepting a plan.**
`showThinkingSummaries` displays thinking summaries where a collapsed stub would otherwise be. `showClearContextOnPlanAccept` adds a "clear context" option to the plan accept screen. These two, like the pair in problem 4, can go in any settings file.

**6. Someone adds `showNotificationPreviews` to `~/.claude/settings.json`. What is wrong?**
The file is the mistake. This key, which decides whether desktop notifications preview the conversation, is global config, and Claude Code keeps it in `~/.claude.json`.